**Late drop in a `prompt.submit` hook (Claude Code mods)**

A late drop happens when a Claude Code mod's `prompt.submit` hook returns `{ drop: 'the reason' }` after `next(e)` has already let the prompt through. Calling `next(e)` hands the event to the next handler and finally to Claude Code itself, so the prompt can no longer be stopped. It still goes through, and the hook fails with a message that includes `a drop after its next() was answered`. Make the decision to drop before calling `next`.

```javascript
// Wrong: the drop comes too late
on('prompt.submit', async ($, e, next) => {
  await next(e)
  return { drop: 'Too late' }
})
```